**Q: Our GKE cluster went to 1.37.2-gke.1325000 and now no Claude Managed Agents session gets a sandbox. The dispatcher logs `failed to convert object version` and `connection refused`. What happened?**

Those symptoms match a cluster that reached 1.37.2-gke.1325000 while an Agent Sandbox resource type still recorded `v1alpha1` among the versions its objects were stored as. GKE cannot update such a type. `kubectl api-versions` keeps printing both `v1alpha1` and `v1beta1`, and no session gets or resumes a sandbox. This prints what one of the four types records:

```sh
kubectl get crd sandboxes.agents.x-k8s.io -o jsonpath='{.status.storedVersions}'
```

Patch `storedVersions` to `v1beta1` only if every object received the empty migration patch on 1.36.3-gke.1767000 or a later 1.36 version. Otherwise, ask Google Cloud support first.